An administrator who wants to bring a key to a Claude Platform workspace has to check the workspace first, because not every workspace is eligible. Two questions decide it: does the workspace have Standard data retention (30 days), and does it use Enterprise Frontier Safeguards, a beta feature? A yes to either is enough. Organizations considering zero data retention (ZDR) alongside their own key run into this restriction, which is part of customer-managed encryption keys (CMEK).